**How unpinned model aliases resolve in Claude Code**

Model aliases in Claude Code resolve to a built-in default for the provider when no specific model version is pinned. This holds for deployments through Amazon Bedrock, Google Cloud's Agent Platform, Microsoft Foundry, and Claude Platform on AWS. The built-in default carries two risks: it can lag the newest release, and it may not yet be enabled in your account. Variables such as `ANTHROPIC_DEFAULT_OPUS_MODEL` pin a version instead.